**Checking a batch from the terminal**

With an Anthropic API key and a batch ID stored in environment variables, one shell command is enough to see the state of a Message Batch on the Claude API:

```bash
curl https://api.anthropic.com/v1/messages/batches/$MESSAGE_BATCH_ID \
    -H 'anthropic-version: 2026-10-21' \
    -H "Authorization: Bearer $ANTHROPIC_API_KEY"
```

Two headers are sent: the version string and the bearer credential. No request body is involved, as this is a GET. The command invokes the endpoint that the beta reference titles Retrieve a Message Batch.